**What do I need in place before Claude Code Review can cover my whole GitHub org? I have write access to every repo, so I assume I'm set.**

Write access isn't enough. It lets you add individual repositories, but organization-wide coverage in Claude Code Review has three requirements, and all must be met:

* The GitHub account you connected to Claude has to be an owner of that GitHub organization.
* The organization has to be hosted on github.com. A personal GitHub account doesn't qualify.
* A monthly spend limit has to be set, either for your Claude organization or for Code Review.

You also need the Owner role or the Claude Ship Admin permission in your Claude organization to change Code Review settings at all.